**The Airtable plugin for Claude**

The Claude plugin marketplace on claude.com lists a plugin named Airtable. Its listing explains the plugin in two steps: it says what Airtable is for, and then it says what the plugin gives Claude.

On the first point, the listing calls Airtable "the database and operations layer for your agents." The description has two parts, a database and a layer for operations, and the listing applies both to a broad range of work. It names five business functions that agents might be running: product, marketing, sales, ops and HR. It also adds a sixth, open-ended case, a custom business app.

On the second point, the listing says that the plugin "makes Claude fluent in Airtable," and it breaks that fluency into three abilities:

1. **Creating bases and schema.** This ability concerns structure, meaning the bases themselves and the schema that defines how their data is organized.
2. **Working with records.** This ability concerns the data held inside that structure.
3. **Sharing UI for collaboration.** This ability concerns the user interface through which the work is shared.

The plugin also carries a component with it. It bundles the Airtable MCP server, where MCP stands for Model Context Protocol, and the listing identifies this server as the official one. The server is therefore part of the plugin's package.